**Should my Usage and Cost API integration identify itself to Anthropic?**

*We maintain a dashboard product that pulls Claude usage reports through the legacy Usage and Cost API. I've only ever sent the key and version headers. Is there anything else an integration is expected to send?*

Add a `User-Agent` header that names your application. Anthropic asks integration builders to set it because it helps Anthropic understand usage patterns. The suggested shape is an app name, a version and a URL in parentheses:

```text
User-Agent: YourApp/1.0.0 (https://yourapp.com)
```

Replace the placeholder name, version and address with your own, and send the header alongside `x-api-key` and `anthropic-version` when you call endpoints such as `/v1/organizations/usage_report/messages`. The Usage and Cost API is the legacy usage and cost API for Claude Console organizations.